An indie app developer on a subscription plan notices she is hitting her allowance sooner since she began letting Claude run several pieces of a job side by side. She wants to know the cause and what she can control.

Anthropic flagged this when it launched redesigned Claude projects in beta in Claude Code on September 17, 2026. A project can run several threads at once, and each thread is a full Claude Code session. Because of this, projects can reach usage limits faster. Two tools are available to her. She can check project-specific usage, and she can select the model and effort levels used by the coordinator chat, which directs the work, as well as by the worker threads that carry it out.